The advisor tool, which is in beta on Claude Platform, involves two models: the executor, which uses the tool, and the advisor, named by the advisor's own `model` setting. When Claude Mythos 5.2 (`claude-mythos-5-2`) is the executor, the advisor has to be either Claude Mythos 5.2 or Claude Fable 5.2. Set the advisor's `model` to `claude-mythos-5-2` or `claude-fable-5-2`. A migration from `claude-mythos-5` therefore has two model names to update when the advisor tool is in use.